**The last step on a deployment checklist**

A real-estate agency's developer is writing a runbook for edits to its MCP tunnel in Claude Enterprise, which lets agents search property listings from Claude. His draft ends once the infrastructure reports healthy, and he wants to know whether anything should follow.

One step remains after a change is applied: testing the tunnel with a tool call. For the agency, that could be a listing search made from Claude.

The test follows the platform checks. On Kubernetes, those confirm that no old pod is left and each new pod is Ready. On Docker Compose, the proxy log must show `mcp-proxy listening`, and the tunnel client log must show `relay authenticated` with no `at capacity` line.

The runbook should note one exception. The test closes the procedure unless the steps of another procedure sent the operator to apply the change.